A QA tester has read the agent's statement that its outside request was blocked. She wants evidence that comes from somewhere other than the agent.

NVIDIA OpenShell, the sandbox runtime in the Claude Managed Agents self-hosted quickstart (anthropics/claude-quickstarts), keeps its own log, which does not depend on what the agent says. With `$sandbox` set to the session's sandbox name, she runs:

```sh
openshell logs "$sandbox" --source sandbox -n 500 | grep -E 'ALLOWED|DENIED' | grep -v SSH:
```

The output has one `ALLOWED` or `DENIED` line per connection and per request, giving the program, the destination and the reason. A blocked `curl` to `example.com` appears twice, once at the name lookup and once at the connection.

Two limits apply. Adding `--level warn` hides policy events, so she leaves it off. Filesystem denials are not logged, so the refused write to `/etc` will not appear here.